# Decision guide: setting limited Microsoft 365 connector tools to Always allow (Team and Enterprise admins)

On Team and Enterprise plans, users can't choose Always allow for 11 of the Microsoft 365 connector's write tools unless an admin has set the tool to Always allow on or after November 9, 2026:

`outlook_send_mail`, `outlook_forward_mail`, `outlook_send_draft`, `outlook_create_event`, `outlook_update_event`, `outlook_delete_event`, `outlook_respond_to_event`, `outlook_set_vacation`, `teams_send_chat_message`, `teams_send_channel_message`, `teams_reply_channel_message`

**Has the organization enabled HIPAA?** If so, it isn't part of these changes to default blocks and limits. Neither an admin's Always allow nor a first-time install ends the limit.

**Was the connector first added after November 9, 2026?** Then the limit doesn't apply. Admins set each tool to Always allow, Always ask, or Blocked, and users can choose Always allow for any tool that an admin set that way. Removing and re-adding the connector usually keeps the original install date, so it usually doesn't change whether the limit applies.

**In other organizations, you have two options per tool:**

1. *Leave it.* Users confirm every use until the limit is removed on or after December 9, 2026.
2. *Set it to Always allow.* The limit ends right away for that tool once it's saved on each of the organization's Microsoft 365 connectors. A user who chose Always allow in the past may find that earlier choice active immediately, so Claude can stop asking that person.

**What Always allow permits.** Claude may use the tool without asking anyone first, including in "Automatically approve" mode and in some scheduled tasks, such as a cloud scheduled task set to "Automatically approve" or a Claude Code routine. Keeping a tool on Always ask has its own cost: scheduled tasks in the cloud may wait for approval or finish without it.